**`ANTHROPIC_API_KEY` in the ACME Tickets demo**

`ANTHROPIC_API_KEY` is required for chat in the entertainment demo, ACME Tickets, of the GitHub repository anthropics/commerce-agents. The key can be placed in either of two locations: the `.env` file at the root of the repository, or the environment. It is not needed for browsing the catalog, and the widgets of the merchant portal do not need it either.